A key held in Azure Key Vault or Google Cloud KMS can't be registered on Claude Platform on AWS, and a multi-region AWS KMS key doesn't meet the requirements either. What qualifies is a single-region AWS KMS key from the workspace's own AWS account and region, with a key policy granting access to the `aws-external-anthropic.amazonaws.com` service principal. These are the conditions for customer-managed encryption keys (CMEK) on that platform.